**No `safeguard_results` in the upstream response**

`safeguard_results` is the response field that Claude Code auto mode's server-side checks use. When an LLM gateway's logs show that the upstream's own response lacks it, the operator should look at routing: confirm that the route ends at a Claude model, in a format the upstream accepts. One more explanation is possible, which is that the server-side checks haven't reached that platform yet.